Developers who want full control over a reusable capability for Claude work with a simple structure. They create a folder, put Markdown instructions in a file called SKILL.md, and add any reference files, executable scripts or code that the job requires. According to Anthropic, a folder of that kind is all that a skill consists of in Agent Skills.